**Q: The replies in the Claude Cookbook ticket router begin with headers like "Billing Support Response:". I assume the Python code prepends those?**

No, the code does not add them. In the routing example of the "Basic workflows" recipe (December 19, 2024), the opening words come from the prompts. The first guideline of every route prompt fixes how the reply begins, as in `1. Always start with "Billing Support Response:"`. The four openings are:

- billing: "Billing Support Response:"
- technical: "Technical Support Response:"
- account: "Account Support Response:"
- product: "Product Support Response:"

The recipe's routing function simply returns the LLM's answer to the selected prompt, so the header is text that the model is instructed to write. The recipe is a sample meant to demonstrate routing, not production code.